**Registry types to avoid with Claude Desktop on 3P**

`REG_EXPAND_SZ` should not be used in a Windows registry policy for Claude Desktop on third-party (3P). A value of that type makes the app treat machine policy as present, yet the app can't read the value. `REG_QWORD`, `REG_MULTI_SZ`, and `REG_BINARY` values are not read either, and a configuration key written as one of those three types counts as unset. Write values as `REG_SZ`.